**Q: I've piled up plugins, hooks, and MCP servers in Claude Code, and CPU usage is now terrible. What's the quickest way to find out if one of them is to blame?**

Restart Claude Code in safe mode from your shell:

```
claude --safe-mode
```

Safe mode is the check for whether a plugin, MCP server, or hook is the source of high CPU or memory usage. Compare resource use in that session with what you saw before. If usage drops, your next step is to debug your configuration to find which specific one is responsible. The other recommended remedies for heavy resource use are running `/compact` regularly, restarting Claude Code between major tasks, and considering adding large build directories to `.gitignore`.